**Four team slots, three people**

Suppose a template shows 4 team members and the content has 3. The pptx skill in `anthropics/skills` removes the 4th member's whole group, picture included. Lists get similar care: items are never concatenated, each has its own `<a:p>`, and spacing is kept by reusing a sibling's `<a:pPr>`. A typed `•` is not allowed, since the layout supplies bullets, and `<a:buChar>`, `<a:buAutoNum>` or `<a:buNone>` are added only to override them. To bold a title, section header or inline label, set `b="1"` on its `<a:rPr>`. Spaces at either end of a string call for `xml:space="preserve"` on the `<a:t>` element.